**Each of my research agents gets the same source material but a slightly customized prompt around it. Do they share cache entries?**

They don't. In a Claude multi-agent design, N parallel workers that each assemble a slightly different prompt over the same context write N separate cache entries and read none of each other's. The Claude API's prompt cache matches on the exact bytes of the prefix, so "nearly the same" counts as different.

When input cost dominates your bill, two designs turn those writes into cache reads: fewer parallel lanes that share a byte-identical prefix, or a single worker making N sequential passes. If you keep parallel lanes, remember that an entry is readable only once the first response begins streaming, so start one lane ahead of the rest.